**A conversation over a request log**

Two engineers were studying Anthropic's three-request security audit, which illustrates task budgets on the Claude API (beta, header `task-budgets-2026-03-13`; `claude-opus-5-6` is among the supported models). The budget, an advisory token allowance for one agentic loop, was 100,000 tokens.

"The first request is one sentence," said Noor. "About 20 input tokens. How can it cost 5,000?"

Dmitri pointed at the response. "Claude produced thinking and a `tool_use` block, 5,000 tokens together. The budget follows what Claude generates and sees. The size of what you posted tells you little."

"Then the last request should be the disaster. It's roughly 13,000 input tokens."

"It took 7,200. Most of that payload was history Claude had already processed. The new parts were a 1,200-token tool result and the 6,000-token report Claude wrote."

Noor added the columns. The payloads went from about 20 to about 7,800 to about 13,000, around 20,820 input tokens transmitted in total. The budget had been charged 19,000.

"Those totals are close, but they measure different things," Dmitri said. "One counts everything the client sent, repeats included. The user's message travelled three times and the first assistant message twice, and the budget counted each of them once. The other includes output, like that final report, which never appeared in any of the three payloads."

"So what's the rule for a single request?"

"Add two things: the tokens Claude generates, whether thinking, tool calls or text, and any content it hasn't seen before. Resent messages add nothing."

"Can I read the result from `usage`?"

"No. Only the model sees the countdown."